Who keeps the rights to work contributed to claude-code-playground? The contributor does, apart from a license given to two groups: Anthropic, PBC, which owns and manages the project, and the people or entities who receive software that Anthropic, PBC distributes. The wording "You reserve all right, title, and interest in and to Your Contributions" comes from version 2.2 of the project's Individual Contributor License Agreement, kept in the file CLA.md.